A technical lead at a small telephony integrator is planning a rewrite of the code that pulls phone records from Zoom. She wants access tokens kept away from browser code, and she cannot break reports that still depend on older response fields. The Zoom plugin in the partner-built folder of Anthropic's knowledge-work-plugins GitHub repository has a phone skill example for this case, titled "Phone API Service Pattern (Migration-Safe)". It states three goals. The first is to isolate OAuth token usage to server code. The second is to support the current call history/call element model. The third is to keep compatibility with old payload fields while migrating. The example meets these goals with a small JavaScript service of two functions, `getCallHistory` and `getCallElement`, each of which receives the access token as an argument.